**Curious what a prompt written by Opus for its helpers looks like. How is the one in the Cookbook's Apple earnings example laid out?**

The sample that Claude Opus 5.5 generated in the Claude Cookbook recipe "Using Haiku as a sub-agent" opens with context. It tells each Claude Haiku 5.5 sub-agent, a model call reading one earnings document, that its output will be combined with other agents' extractions from the other quarters of Apple's fiscal year 2023. The extraction is then split under headings that include these:

1. Document identification
2. Total net sales for the quarter
3. Net sales by category, such as iPhone, Mac and Services
4. Net sales by reportable segment, such as Americas and Greater China
5. Key contributors to changes in net sales

Each heading is followed by a list of the specific items to extract.